Priya maintains a recipe website and begins every Claude Code session the same way: she switches how approvals work before asking for any edits. She wants new sessions to open that way already.

Claude Code calls this choice a permission mode, the setting that controls how it approves tool calls. There are six modes: `default`, `acceptEdits`, `plan`, `auto`, `dontAsk`, and `bypassPermissions`. To change the one that new sessions use, Priya sets `defaultMode` in a Claude Code settings file to the name of the mode she wants. Since most of her work is editing pages inside the project, she picks `acceptEdits`, which accepts file edits in the working directory automatically. A colleague who prefers to be asked before most edits, shell commands, and network requests would set `defaultMode` to `default` instead.